Priya, a dental office receptionist, wants help clearing newsletters out of her Gmail account. She assumes she will have to export her mail or paste messages into a chat, and she isn't sure how an assistant could tell which newsletters she never reads.

No export is needed with Claude in Chrome, the browser extension that lets Claude work in Chrome. It operates inside her own Gmail session, so the one requirement is that she is logged into Gmail before she starts the Claude in Chrome session.

Once in that session, Claude can read the content of emails, see who sent them, and check whether a message has been opened. That last ability makes a request like "flag newsletters I haven't opened in 3+ months" workable.